**Checking a variant recommendation without the conversation**

A user who is told that one version of a Claude-powered app beat the others on an eval needs a way to confirm the numbers without the chat history. The `/claude-api hillclimb` loop, which iterates on an app against a fixed eval, meets that need with an ordering rule: record first, recommend second. Any metric that sways the pick must already appear on the rows, the status table and the report. The place where all of it can be checked is the flow directory, through its `vN/` files, `narrative.md` and `report.html`.